**Calling `client.beta.messages.create()` in TypeScript enables all of Claude's betas at once, right?**

No. With the Anthropic TypeScript SDK, you opt in to a particular beta feature of the Claude API by naming it. Each feature has a beta header, an identifier string, and that string goes into the `betas` array of the request that creates the message. Context editing, for instance, uses the header `context-management-2025-06-27`:

```typescript
const client = new Anthropic();
const response = await client.beta.messages.create({
  model: "claude-opus-5-6",
  max_tokens: 1024,
  messages: [{ role: "user", content: "Hello, Claude" }],
  betas: ["context-management-2025-06-27"]
});
```

Two things differ from an ordinary request here: the call goes through the client's `beta` property, and `betas` lists the header of the feature that you want. For a different beta feature, supply that feature's own header.